Before each eval run of his invoice-extraction tool, a developer checks by hand that nobody has touched the grading script. He forgets often enough that he no longer trusts comparisons between runs.

The `/claude-api hillclimb` workflow, which tunes a Claude-powered app against a fixed eval over several rounds, has a built-in check for this. During setup the user names the harness paths: the runner script, the grader and any file the eval command executes. Claude records them as repo-relative paths in `_state.json.harness_paths`. For this project the entry could be:

```json
"harness_paths": ["evals/run.py", "evals/grade.py", "evals/normalize.py"]
```

The eval runner refuses to start when any listed file has changed since the user last ran it with `--approve-harness`. If he fixes a bug in `evals/grade.py`, he reviews the edit and runs the runner with `--approve-harness` before rounds continue.